Real research material is often visual. Market reports contain charts, technical docs include diagrams, and competitive analysis requires comparing screenshots. A research agent limited to text cannot examine those directly. To have Claude work with images, PDFs and similar content in the Claude Agent SDK, enable the `Read` tool, for example with `allowed_tools=["WebSearch", "Read"]` in the Python `ClaudeAgentOptions`.